A robotics lab has full-length vectors for its firmware source files and needs a few lines of Python to make quarter-length copies for a small on-site machine.

The vectors come from Voyage AI's `voyage-code-4` (Anthropic has no embedding model). It returns 1024-dimensional floats by default, as Matryoshka embeddings, which are coarse-to-fine representations that can be cut to their leading dimensions and renormalized. With the `voyageai` package and NumPy:

```python
import voyageai
import numpy as np

def embd_normalize(v: np.ndarray) -> np.ndarray:
    row_norms = np.linalg.norm(v, axis=1, keepdims=True)
    if np.any(row_norms == 0):
        raise ValueError("Cannot normalize rows with a norm of zero.")
    return v / row_norms

texts = ["Sample text 1", "Sample text 2"]
embd = voyageai.Client().embed(texts, model="voyage-code-4").embeddings
short_dim = 256
resized_embd = embd_normalize(np.array(embd)[:, :short_dim]).tolist()
```

The slice keeps the first 256 columns. `embd_normalize` divides every row by its Euclidean norm, and it raises `ValueError` for a zero-norm row to avoid dividing by zero.